Twelve minutes of compiling stand between the first and last steps of a 3D-printing slicer's GitHub Actions build. Step one saves GitHub's identity token to a file, and the final step asks Claude to explain any build warnings. By then the saved token is too old to use.

The build authenticates with Workload Identity Federation (WIF), which exchanges a GitHub-issued OIDC identity token for a short-lived Anthropic access token. Each GitHub token expires roughly 5 minutes after issuance. The endpoint that issues them, `ACTIONS_ID_TOKEN_REQUEST_URL`, stays valid for the entire job, so a fresh token is available at any point. The fix is to fetch after compilation, just ahead of the Claude API call:

```yaml
- name: Fetch GitHub OIDC token
  run: |
    curl -sS -H "Authorization: Bearer $ACTIONS_ID_TOKEN_REQUEST_TOKEN" \
      "$ACTIONS_ID_TOKEN_REQUEST_URL&audience=https://api.anthropic.com" \
      | jq -r .value > "$ANTHROPIC_IDENTITY_TOKEN_FILE"
```

The workflow needs the `id-token: write` permission for this request.